The Deploy on AWS plugin for Claude does not consult the user on every choice it meets while deploying an application to AWS. Straightforward decisions are made automatically by the plugin. A prompt reaches the user only when a choice is, in the words of the marketplace listing, "genuinely ambiguous." Combined with a default of dev-sized configurations, this settles how much the plugin decides on its own.